Several symptoms can share one cause in a Claude Managed Agents session with async tools (beta, header `managed-agents-2026-04-01`): 400s on `user.message` events, possibly 400s on answers to calls, and a `model_request_failed_error` on the stream whose text says nothing about geography. Check whether the workspace still allows the session's inference geography. Interrupting the agent remains possible in the meantime. The remedy is to allow that geography again and, if the stream reported the error, follow up by sending a message.